**If I update a memory in a Claude Managed Agents memory store and don't attach any condition, the update just goes through no matter what the content currently is. Is that correct?**

Yes. In the beta Memories API, the condition on an update is a `BetaManagedAgentsPrecondition`, and it is optional. Leave it out and the update is unconditional. Include one and the update applies only when that condition holds for the memory being updated.

There is currently just one supported variant, `content_sha256`, which checks the memory's current content against a hash that you supply. So the choice today is between an unconditional update and one guarded by a content hash.